A founder running a meal-planning app tracks dozens of numbers and cannot tell her board in one slide whether the product is healthy. She wants a short list that covers the whole picture without burying anyone.

The metrics-review skill in the product-management plugin, from Anthropic's knowledge-work-plugins GitHub repository, offers one: L1 metrics, also called health indicators. These are the 5-7 metrics that together give a complete picture of product health. They work as a set because they map to the key stages of the user lifecycle: acquisition, activation, engagement, retention, monetization and satisfaction. In the skill's hierarchy, L1 metrics sit below a single North Star metric and above L2 diagnostic metrics used for drill-down. She can start a review organized this way with:

```
/metrics-review last quarter
```